**Consecutive thinking blocks form one unit**

Consecutive thinking blocks, within one assistant turn and with no block of another kind separating them, are checked as a group on Claude models with preserved thinking. When your code leaves thinking out of a Claude API request, the group is all or nothing. Send every block in it or omit every block in it. The wider limit still holds: only the oldest, the newest, or all thinking in the conversation may be left out.